A warehouse robotics console streams follow-up messages to Claude about a job already underway. Some follow-ups include pointers to other tools, and the Messages API rejects them with a 400 error containing ``a `tool_result` that holds a `tool_reference` block``.

The job is an async tool call, and its later results can't carry `tool_reference` blocks. The repair depends on the kind of follow-up.

For a progress update, the developer removes the blocks, and removes the whole result if it has no other content. When that empties the `user` message, he doesn't send the request and sends the call's next result once it's ready.

For a late result that ends the call, he removes the blocks and keeps the result. If no `content` remains, he adds short text saying how the call ended, such as "The job finished." In both cases, Claude doesn't receive what was removed.